**Q: How many connectors does Tray.ai have? Multi-step workflows supported?**

Tray.ai has 700+ connectors, according to its listing in the Claude marketplace on claude.com, and the same figure appears in its tagline, "Automate 700+ apps & workflows with governance". On the second question, yes: the listing says that Tray.ai supports "complex, multi-step workflows". It puts the connector count and the multi-step support together to make a broader statement, that Tray.ai "can handle virtually any automation your business needs". That statement is the listing's own claim about the plugin, and it is qualified by the word "virtually".